`client.beta.deployments.create` is the Python SDK method that creates a scheduled deployment in Claude Managed Agents (beta). It takes a name, an agent ID, an environment ID, the initial events that start each session, and a cron schedule. Here `agent` and `environment` are existing objects:

```python
deployment = client.beta.deployments.create(
    name="Weekly compliance scan",
    agent=agent.id,
    environment_id=environment.id,
    initial_events=[
        {
            "type": "user.message",
            "content": [{"type": "text", "text": "Run the weekly compliance scan."}],
        },
    ],
    schedule={
        "type": "cron",
        "expression": "0 20 * * 5",
        "timezone": "America/New_York",
    },
)
```